Fifty employees and no employees were both reported for the same company within one minute by the QuickBooks connector, according to Anthropic's Small Business plugin. `qbo_payroll_get_employees` gave `total_count: 50`, and `qbo_payroll_get_company_payroll_readiness` gave `has_employees: false` with `run_payroll_ready: false`. The two tools draw their answers from separate places. This contradiction is a different failure from an empty payroll source, and the `payroll-prep` skill handles each in its own way. The plugin's QuickBooks report traps file records the case as Trap 7.